**One message, a picture and a question**

A catalog tool needs captions for product photos, which means giving Claude both the photo and an instruction. A single `user` message in the Messages API can do that. Write `content` as an array instead of a string, add a block whose `type` is `image`, and add a `text` block holding the instruction. Claude takes in both kinds of input, which is the Claude API's vision feature. In Python, the array looks like this:

```python
content = [
    {
        "type": "image",
        "source": {
            "type": "url",
            "url": "https://platform.claude.com/docs/images/vision-example.jpg",
        },
    },
    {"type": "text", "text": "Write a one-line caption for this photo."},
]
```